Priya maintains a small Node service and has a Claude Code skill (a `SKILL.md` file of instructions, run with `/skill-name`) that tidies her changelog. Every time it runs, she clicks through the same approval prompts, and she wants them gone for that job.

The `allowed-tools` field in the skill's frontmatter handles this. When she or Claude invokes the skill, Claude can use the tools listed there without asking for approval.

The grant is temporary. In the main conversation, it clears when she sends a message after the turn that invoked the skill has ended, so a follow-up request later on will prompt again. If Priya wants those tools approved for the whole session, the skill field is the wrong place; she should add allow rules to her Claude Code permission settings.